Restarting the stack right after unpausing an agent can cost files on a Docker Compose install of self-hosted Claude Managed Agents. A restart triggers a check, and without a restart the check still comes hourly. Any session whose `/workspace` volume went past the idle limit, set by `CMA_SANDBOX_WORKSPACE_KEEP` in `.env`, can have that volume deleted. The deletion comes from the next idle-volume check after the unpause.